**One request shape for models that think by default and models that don't?**

*I route between Claude models. Some reason unprompted and others need to be asked. I'd rather not branch.*

You can avoid the branch on models that support adaptive thinking, the mode where Claude determines per request whether to think and for how long. Set the `thinking` parameter of the Messages API request to this value:

```json
{"type": "adaptive"}
```

In the Python SDK, that is the argument `thinking={"type": "adaptive"}` to `client.messages.create`. With it in place, the same request works on a model that thinks by default and on a model that thinks only when asked. You supply no token budget, because Claude sets the length of its thinking itself.